**Letting the main agent see the claim and the challenge**

The final weighing of evidence is left to the main agent in Anthropic's Python orchestration mode example for the Claude API. If a subagent reports a bug and a second agent refutes that report, the orchestrator receives what the first agent found along with what the second concluded. A confirmed result arrives paired in the same way. The function that runs the subtasks, runs the verification wave over their results and returns both is `run_workflow`.